# Worked example: an export task in a Claude Code cloud session

Priya wants Claude to export a sales report. The remote MCP server behind the report offers the export only as an MCP task, which is a long job that the server runs itself.

**Choosing a place.** She starts a cloud session herself in an Anthropic-hosted environment, which is one of four places where cloud tool calls can become tasks. The other three are cloud scheduled tasks in Claude Code that she creates herself and runs in Anthropic-hosted environments, new **Cowork** sessions started from the message box that run in the cloud, and new chats in the unified Claude experience on Pro, Max, Ultra, Team, and Enterprise plans.

**First attempt.** The server is defined in `.mcp.json`, and the tool returns the server's error. Cloud sessions give no tasks to servers from `.mcp.json` or a plugin. Priya adds the server as a claude.ai connector, and because it supports tasks on protocol revision 2026-07-28, its calls can become tasks.

**Delegation.** The main conversation starts a subagent that isn't a fork, and the subagent calls the export. Such a call can become a task in cloud sessions and chats that have tasks. A task that ends within two minutes delivers its result to the subagent. This export takes longer, so its result goes to the main conversation.

**A question midway.** The task asks which region to include. Priya selects **Allow** on the permission prompt, but the form closes before she answers. The task keeps waiting, as it also would after a denied prompt. She asks Claude to show the question again and completes the form.